**Q: Our integration test for Linked billing is flaky. It links a customer, bills a message immediately, and sometimes gets `user_profile_billing_not_authorized`. Are we saving something wrong?**

Timing is the first thing to rule out. In the Linked billing beta of Claude Platform OAuth, a newly created connection between a customer's Claude organization and your user profile can take about 10 seconds to start working, counted from the code exchange. A first Claude API request that arrives inside that window can be refused with `user_profile_billing_not_authorized`, which `/v1/messages` reports in `error.details.error_code`.

Have the test resend the request once those 10 seconds are over. A refusal that persists after the wait isn't explained by this delay, so troubleshoot that error code for other causes.